**`deniedModels` and IDs without a minor version**

A `deniedModels` entry in Claude Code that gives a model ID with no minor version reaches beyond that release. `"claude-opus-5"` blocks Opus 5 and also later minor versions such as Opus 5.5. Writing `"claude-opus-5-0"` limits the block to Opus 5 alone. The key is a list of models to block, works only in managed settings, and requires Claude Code v2.1.283 or later.

```json
{
  "deniedModels": ["claude-opus-5-0"]
}
```